HTTP status 409 is one possible answer to `DELETE /v1/organizations/claude_tag/bundles/{bundle_id}/domains/{domain_id}`, the beta Claude API request that removes a Claude Tag Bundle Domain. The Delete Bundle Domain method lists a single specific code for that status, which a client reads from `error.details.error_code` in the response body: `slack_channel_set_up_settings_conflict`.